**I coded my TypeScript Agent SDK client to expect `user_message_uuid` on exactly one reply frame per turn. Is that still safe?**

That assumption fits versions before v0.3.265, which set the field on one reply frame per turn. On Agent SDK v0.3.265 or later it no longer holds. `user_message_uuid` names the message of yours that the turn is answering, and that message can change mid-turn. For example, a turn started by a message with `isSynthetic: true` switches to a regular message of yours when Claude Code picks one up between tool calls.

When such a change happens, the first reply after it carries `user_message_uuid` too. Update your client to rebind the reply whenever a reply frame arrives with a different value, instead of reading the field once and ignoring it afterward.